**Fields of a service account object**

A service account object in the example response of List Service Accounts (`GET /v1/organizations/service_accounts`, beta organization API of the Claude API) has eleven fields: `id`, `archived_at`, `archived_by_actor_id`, `created_at`, `created_by_actor_id`, `description`, `name`, `organization_role`, `type`, `updated_at` and `updated_by_actor_id`. The object appears inside the `data` array and looks like this:

```json
{
  "id": "svac_01SDCCSbTxrXDpWc1phhtcfK",
  "archived_at": "2019-12-27T18:11:19.117Z",
  "archived_by_actor_id": "archived_by_actor_id",
  "created_at": "2024-10-30T23:58:27.427722Z",
  "created_by_actor_id": "created_by_actor_id",
  "description": "description",
  "name": "ci-deploy-bot",
  "organization_role": "admin",
  "type": "service_account",
  "updated_at": "2024-10-30T23:58:27.427722Z",
  "updated_by_actor_id": "updated_by_actor_id"
}
```